`--ax-screen-reader` is a Claude Code command-line flag that turns on screen reader mode for a single session. In that mode, Claude Code prints plain, labeled lines that a screen reader such as VoiceOver or NVDA reads in order, in place of its visual terminal interface. Pass the flag when starting Claude Code:

```bash
claude --ax-screen-reader
```

The flag covers only the session it starts.